A developmental biologist agrees that her field relies too much on snapshots, but the idea feels abstract. She wants to see what an actual project on moving, changing systems might look like.

Three examples come with Intuition Pump #4, "Static vs. Dynamic Understanding," an ideation prompt in the scientific-problem-selection skill of Anthropic's Bio-Research plugin. The prompt holds that biological "parts lists" are understood while dynamic processes rarely are. The first example is understanding growth factor signaling as we understand turning a key in a car engine. The second, closest to her work, is time-resolved cell atlases with lineage tracing through entire development. The third is following metabolite flux through pathways in real time. The skill then asks the user which dynamic process in their field is observed as static snapshots, and how its full temporal or spatial dynamics might be captured.